To get the next reply in a Claude chat from another model, look beside the send button and click the model name shown there. Then pick one of the listed models. When the wanted model isn't among the first choices, further options appear after clicking "More models". Switching this way is possible at any point in the chat.